# Troubleshooting: Null or Puzzling Values in Compliance API Settings Updates

**Where this applies.** `GET /v1/compliance/activities` in the Compliance API returns `ClaudeOrganizationSettingsUpdated` activities. Every item in such an activity's `updates` array identifies a changed setting through `type`, usually alongside `current_value` (after) and `previous_value` (before). Both value fields are optional and may be null, and what a null means depends on the type.

**Symptom: a `claude_code_managed_settings` entry has null on both sides.**
This is the defined behavior. The API reports that the organization's Claude Code managed settings changed, but it withholds their contents, so `previous_value` and `current_value` are null every time. Read three other fields when they are present: `settings_uuid` identifies the settings, `previous_version` is the version number before the change, and `current_version` is the version number after it.

**Symptom: a `smart_reports_enabled` entry has `previous_value: null`.**
Smart Reports are reports on how the organization uses Claude, and this boolean setting turns them on. A null earlier value indicates that the setting had never been set for the organization, so the plan default was in effect. Displaying that null as "off" is a mistake; label it "plan default".

**Symptom: an `account_session_duration_seconds` entry shows a large number.**
The enterprise account session duration is expressed in seconds in both value fields. A `current_value` of `28800` therefore corresponds to 8 hours. Divide by 3600 before presenting the figure in hours, and check for null before doing the arithmetic.